**Why an allowed tool's call can be blocked**

A call to a tool that the organization permitted can still be blocked in Claude Desktop's Claude tab on a third-party (3P) deployment. The cause is Auto mode's safety classifier, which keeps reviewing calls even when the tool's `toolPolicy` value is `"allow"`. That review is absent once the app has moved a task or scheduled run to Manual, which can happen when the model lacks Auto mode support. In that case the `"allow"` setting remains in effect by itself.